`resized_size`, a Python helper that you run in your own code, supplies the divisors for turning a Claude API pixel coordinate into a relative coordinate in [0, 1]. Give it the width and height of the image you uploaded, and it returns the dimensions of the image Claude processed. Divide x by that width and y by that height. The default limits fit standard-resolution-tier models; high-resolution-tier models need `max_edge=2576` and `max_tokens=4784`.

```python
import math


def count_image_tokens(width: int, height: int) -> int:
    return math.ceil(width / 28) * math.ceil(height / 28)


def resized_size(
    width: int,
    height: int,
    max_edge: int = 1568,
    max_tokens: int = 1568,
) -> tuple[int, int]:
    def fits(w: int, h: int) -> bool:
        return (
            math.ceil(w / 28) * 28 <= max_edge
            and math.ceil(h / 28) * 28 <= max_edge
            and count_image_tokens(w, h) <= max_tokens
        )

    if fits(width, height):
        return (width, height)
    if height > width:
        resized_h, resized_w = resized_size(height, width, max_edge, max_tokens)
        return (resized_w, resized_h)

    aspect_ratio = width / height
    lo, hi = 1, width
    while lo + 1 < hi:
        mid = (lo + hi) // 2
        if fits(mid, max(round(mid / aspect_ratio), 1)):
            lo = mid
        else:
            hi = mid
    return (lo, max(round(lo / aspect_ratio), 1))


resized_w, resized_h = resized_size(1075, 1520)  # (924, 1307)
x, y = 462, 653.5
print(x / resized_w, y / resized_h)  # 0.5 0.5
```